The Claude Academy connector, which lets a user search, read, and work through courses and tutorials from Anthropic's free learning site within Claude, has a page with further information at academy.claude.com/help/mcp. The connector's listing in the claude.com marketplace points there after describing what the connector receives, what its server logs never record, and how exercise input is handled.